# Troubleshooting an MCP Events Server

These entries describe expected behavior under the non-normative server SDK guidance of SEP-3415, the MCP Events Extension (created 2026-10-05). Code names come from its Python examples.

**Webhook is missing from the `delivery` array in `events/list`.** The SDK computes this array. Webhook appears when the server has `webhook_ttl` configured, push appears when the transport supports streaming (Streamable HTTP or stdio), and poll SHOULD be on by default. Check the configuration, the transport, and whether the author explicitly disabled the mode.

**The first poll returns no events.** This is the bootstrap step of a check function such as `check_email(context, arguments, cursor)`, which reports changes since a cursor:

```python
if cursor is None:
    current = await gmail.history().get_current_id()
    return EventResult(events=[], cursor=current)
```

A call without a cursor yields only the current position. Later calls query the upstream from the cursor, filter by the arguments, and return events together with a new cursor such as `history.historyId`.

**Webhook deliveries stopped after a server restart.** With short granted TTLs the SDK may hold subscriptions in memory with no external storage, so a restart loses all of them. Clients resubscribe on their next refresh cycle and pass their last persisted cursor.

**Events from the outage never arrived.** The result depends on the event type. One backed by a durable upstream resumes without gaps. An emit-only type, which has no check function and is fed by `server.emit()`, loses whatever occurred during the outage.

**Poll subscribers see fewer events than were emitted.** For an emit-only type, `events/poll` reads from the SDK's ring buffer and passes through the author's `match` (filtering) and `transform` (payload shaping) hooks, the same ones used for push and webhook subscribers. Inspect `match` against the subscription's arguments.